**Reading a refusal from the TypeScript SDK during EFS setup**

*My call failed with a long blob of text. I'm fairly new to this API. What part of it should I actually look at?*

Find `error.details.error_code`. When the Admin API refuses a request for customer-owned storage, the Enterprise Frontier Safeguards (EFS, beta) feature that keeps a workspace's Sealed Safety Data in your own bucket, the Anthropic TypeScript SDK call fails with an error whose text holds the whole response body. That blob is the body, and the code is inside it.

SDKs such as Python and C# report refusals the same way. With the `ant` CLI, the whole response body is printed, and you look for the same field there.